**`disabledBuiltinTools` alongside `replacesBuiltinTools`**

`disabledBuiltinTools` should list `"WebFetch"` when you use `replacesBuiltinTools` to route Web Fetch through your own MCP server in Claude Desktop on third-party (3P). Sessions that use your tool keep Web Fetch despite the entry. It removes Web Fetch only where Claude would otherwise fetch pages directly: versions that ignore `replacesBuiltinTools`, Claude Code in the terminal when it follows your Enterprise Admin Console settings, and users whose permission policy leaves the server out. Any permission policy that sets its own `disabledBuiltinTools` must list `"WebFetch"` as well.